**An adoption report with gaps**

Callum leads internal enablement and sends a monthly summary of how colleagues use Claude. His Ruby export needs identifiers for plugins so it can match them against his own records, and he wants per-person figures for files moving through connectors and for tagged requests.

Two releases of the Anthropic Ruby SDK supplied those analytics fields. Version 2.22.0 (2026-12-16) added plugin IDs to organization plugin analytics. Version 2.23.0 (2026-12-18) added connector file upload and download counts to user analytics, and it added each user's tagged request count to the analytics users report.

Callum upgrades to 2.23.0 or later to get all three. He joins plugin rows on the ID from organization plugin analytics, takes upload and download counts from user analytics, and reads tagged request counts from the analytics users report.